**Cache-breaking changes: mid-session or just after compaction**

Cache-breaking changes cost less when made together on the first request after compaction, in Anthropic's August 24, 2026 triage-agent test on Claude Sonnet 5 with the 5-minute prompt cache. Sessions began at low effort, then switched to default effort and gained one tool. Made at requests 12 and 17, those changes gave $0.95 USD per session; made just after the first compaction, $0.75 USD. Unchanged sessions at default effort cost $0.81 USD. The $0.75 is below $0.81 because of early low-effort requests and second compactions in two unchanged sessions, not caching. Each arm had five sessions.